**Q: What does `--scope` actually do on Claude Code's plugin commands? And I thought `managed` was a valid value everywhere?**

The `--scope` flag names the settings file that a `claude plugin` command writes to. Across the shell subcommands it takes one of three values: `user`, `project`, or `local`. For example, this installs at project scope:

```bash
claude plugin install formatter@my-marketplace --scope project
```

`managed` is not a general value. It is an extra one that `claude plugin update` accepts in addition to the usual three. For `claude plugin install`, the choices remain `user`, `project`, and `local`, with `user` as the default when you leave the flag off.